Content moderation can be arranged as extraction, classification, application of moderation rules, and finally routing. Document data can be extracted, checked against a schema, and then loaded into a database. Marketing copy can be written first and translated into multiple languages afterward. In all three cases the steps do genuinely different work, and Anthropic's article "Common workflow patterns for AI agents—and when to use them" offers them as examples of the sequential workflow.